By default `include_inherited` is `false`, and `/v1/organizations/workspaces/{workspace_id}/rate_limits` then lists only a workspace's overrides, the limits stored on the workspace itself. Turning this optional query parameter on makes Claude's Rate Limits API (Admin API) return the workspace's applicable limits in one request, combining overrides with values inherited from the organization. The parameter takes a boolean, and any other value gets a 400 error.